About 100 words of a plugin skill, its name and description, stay in context at all times. The core knowledge in the body of `SKILL.md`, under 5k words, arrives only once the skill triggers, while references, examples and scripts are pulled in as needed and have no size limit. Anthropic's create-cowork-plugin component schemas, in the anthropics/knowledge-work-plugins repository, call these three tiers of metadata, body and bundled resources the progressive disclosure levels.